Three needs map to three ways of getting a Claude API client in Rust with the beta `anthropic` crate. With no arguments to pass, call `Client::from_env()`. With a key in hand, call `Client::new(key)`. To attach a default header, go through `anthropic::ClientBuilder::from_env()`, add `.default_header(name, value)` and end with `.build()?`. A program should create its client a single time and give clones to the code that needs it.

```rust
use anthropic::Client;

let client = Client::from_env()?;
```